**Claude Compliance API: Cowork and Claude Code session content**

For Claude Enterprise, the Claude Compliance API provides session content from Cowork and from Claude Code. Cowork sessions are covered via Claude, Claude Desktop and Claude Mobile. Claude Code sessions are covered via the CLI (the command-line interface) and Claude Desktop. The session content includes prompts and responses, tool call content, and skills and artifacts content captured as transcript text.